Several related tools in Mateo's travel-booking agent belong to one group, and he has been keeping a side table that maps each call and each answer back to that group. The Claude API's beta Messages endpoint has an optional `toolset_name` field that carries this label on the content blocks themselves. It applies to toolset members, meaning tools that belong to a toolset family. On a `tool_use` block, `toolset_name` is the family that the member belongs to. On a `tool_result` block, it is the family of the paired `tool_use`, so Mateo takes the value from the call that he is answering. In both places the value is a string or null, and a string must be 1 to 64 characters long and match `^[a-zA-Z0-9_-]+$`, which rules out spaces, dots and slashes.